Inline comments on the affected lines of a GitHub pull request, ranked by severity and pointing to logic errors, security vulnerabilities, or broken edge cases, are the output of Code Review. This agent is the problem-finding part of Claude Ship, Anthropic's set of pull request agents for Team and Enterprise plans. To produce its findings, it reads the surrounding code together with the change. It is generally available, and like the other Claude Ship agents it relies on AI and can overlook bugs.